**Legacy Zero Data Retention (ZDR) and customer-owned storage**

Legacy ZDR changes the route to Enterprise Frontier Safeguards (EFS, beta) storage in your own Amazon S3 bucket. In the Claude Console on Claude Platform on AWS, an organization with this arrangement uses a new workspace, selecting the **Enterprise Frontier Safeguards** card and the bucket during creation. In the Admin API, attaching a bucket to a workspace that's on Legacy ZDR moves that workspace to EFS. The request can fail with a `message` saying that the workspace can't move to your own storage. In that case, create a workspace with the bucket already attached.